A regional radio network keeps Python, TypeScript and Go services in one repository, and each will run agent jobs on the network's own studio servers. After finishing the Python service, the developer translates its import line by analogy, guessing a `lib/environments` path for TypeScript. The module isn't found.

The self-hosted worker class in Claude Managed Agents (beta) is named `EnvironmentWorker`, but each SDK keeps it at its own path:

| SDK | Import path |
| --- | --- |
| Python | `anthropic.lib.environments` |
| TypeScript | `@anthropic-ai/sdk/helpers/beta/environments` |
| Go | `anthropic-sdk-go/v2/lib/environments` |

The TypeScript path runs through `helpers/beta`, so the working line is:

```typescript
import { EnvironmentWorker } from "@anthropic-ai/sdk/helpers/beta/environments";
```

For the Go service, the path includes the `v2` segment before `lib/environments`. The factory `client.beta.environments.work.worker(...)` is another way to obtain a worker, and it returns the same class.